`testdino-audit`, the audit skill in the TestDino plugin, has a rule for requests that name TestDino but point at code that is not Playwright code. In that case it tells Claude to do two things: explain that the TestDino audit flow is for Playwright automated tests, and offer a normal review instead. Mentioning TestDino is thus not enough to start the audit flow, because the skill keeps that flow centered on Playwright automated test code.